The placeholder `text` block in an `mcp_tool_result` marks a spot where the Claude Messages API left out an image from a Model Context Protocol (MCP) tool. Under the MCP connector (beta), the developer and Claude both receive it, and the response carries on. It states that an image was left out, but the wording can change, so code shouldn't compare it with a fixed string. Checking each block's `type` is the dependable test.